**Claude Tag's chart looks lower than the figure we usually report. How do I find out why?**

Open the query that Claude Tag posted with the chart. Each chart from the data warehouse comes with the query that produced it, and reading that query shows you what was counted and what was left out. A gap between the chart and your usual figure may come down to a difference in definition, so compare the query against how your team counts the metric. If your team counts it another way, reply in the same thread and explain the difference to Claude.